**Q: For a custom tool call that needs human sign-off, which goes first: running the tool or sending the approval? Claude Managed Agents, Python SDK.**

The decision goes first. Each `agent.custom_tool_use` event in the Managed Agents beta carries `evaluated_permission`. On `allow`, run the tool. On `ask`, send a `user.tool_confirmation` and run the tool only if it was approved. Any other value means you don't run it.

```python
match event.evaluated_permission:
    case "allow":
        allowed = True
    case "ask":
        allowed = approved_by_user(event.name, event.input)
        client.beta.sessions.events.send(
            session_id,
            events=[
                {
                    "type": "user.tool_confirmation",
                    "tool_use_id": event.id,
                    "result": "allow" if allowed else "deny",
                },
            ],
        )
    case _:
        allowed = False

if allowed:
    result = call_tool(event.name, event.input)
```

`approved_by_user` and `call_tool` are functions that you write. A denial is sent too, as `"deny"`.